**Naming the plugin in a Claude Code VS Code install link**

Every plugin install link for the Claude Code VS Code extension has to say which plugin it is for, and it has to use the name that the plugin's marketplace lists. Leaving that value out is not an option. In the `install-plugin` URL, the name goes in the `plugin` query parameter, the only required one of the URL's two parameters. Here it is set to `code-review`:

```text
vscode://anthropic.claude-code/install-plugin?plugin=code-review&marketplace=anthropics/claude-plugins-official
```